For a brewery-supply wholesaler, going back one server version means deciding which outside addresses the ordering agents may still contact. The developer's first draft copies the current allow lists unchanged.

The lists need trimming. The agents run on self-hosted Claude Managed Agents with workload authorization grants (WAG, in beta), where a `wag` vault credential has the server get an OAuth access token from an authorization server for an MCP server. During a rollback, the host of each `wag` credential and of each authorization server stays out of the old release's `mcp` lists and out of `CMA_MCP__ALLOWED_HOSTNAMES`.

A server might then fail to start because another setting lists those hosts. In that case, the developer removes the hosts from that setting too, along with any entry left empty. On a release with grants, the hosts return only after grants, credentials, deletions and access stops are back in order.